**Auditing every model name in a request with background calls**

Your main model handles slow tool calls in the background, yet the request is rejected with a 400 error. Look at the other models in the body. A single entry in `fallbacks` without async tool support causes it, and so does an advisor tool whose `model` lacks that support. The check applies to any Claude Messages API request containing the wait tool, a `"running"` tool result, or a later result for an async call. If your own code retries on a different model, pick one that supports async tools there as well.